**Choosing how to create a project in Claude Cowork**

Classic projects in Claude Cowork group related tasks into a workspace with its own files, context, instructions, and memory. Clicking "+" (or "New," if shown) at Projects in the left navigation panel offers three starting points, and the right one depends on where your material is now.

**Nothing exists yet.** "Start from scratch" sets up a new folder with instructions and files.

**The material is in a Claude chat project.** "Import from project" transfers that project's files and instructions. Pick it in the "Search projects in Chat…" field, which shows recent projects and searches all of them, then name the Cowork project, choose where to save it on your computer, and click "Create." Bulk upload is not supported.

**The material is in a folder on your computer.** "Use an existing folder" makes that folder context for the project. After selecting it, you name the project, choose a save location on the computer, add instructions, attach any additional files, and click "Create."

**If you work on several devices,** check your plan before choosing the folder option. New Cowork projects are saved to your Claude account so that you can pick them up elsewhere, and Claude Desktop automatically moves folder-based projects into the account under the same name, after which the original local project leaves the projects list. That move happens on Pro, Max, and Ultra plans. On Team and Enterprise plans it happens once Chat and Cowork unified, which turns on the combined chat and Cowork experience, is on for you. Without it, a project made from an existing folder stays on that computer and isn't saved to your account.